The solo builder of a bird-feeder troubleshooting agent reads that Claude can hold a long conversation server-side, and that the capability is "in beta". She assumes this means waiting, and starts writing her own history-trimming code in the meantime.

On Claude Platform, a beta header gives access to experimental features and new model capabilities before they become part of the standard API. The capability she read about is message threads, and its header is `message-threads-2026-08-12`.

With that header on her Messages API requests, she sends the full conversation, `system` and `tools` once with `"thread": {"type": "create"}`. Later turns send only new messages, without `system` or `tools`, plus `"thread": {"type": "continue", "previous_message_id": "<previous id>"}`. Requests get smaller, and time to first token stays lower and steadier as the conversation grows. She still keeps the full history, because a 404 `thread_not_found` error calls for a new create request.